The MCP Server Evaluation Guide, part of the mcp-builder skill in Anthropic's anthropics/skills repository, says evaluation questions should stress-test tool return values. A question may elicit large JSON objects or lists that overwhelm the LLM. Questions should also require understanding multiple modalities of data: IDs and names; timestamps and datetimes (months, days, years, seconds); file IDs, names, extensions and mimetypes; and URLs, GIDs and the like. The guide adds that they should probe a tool's ability to return all useful forms of data.